Lena ships a desktop writing assistant on the TypeScript Agent SDK. When Claude Code won't launch, her app shows a "Try again" button, and users click it repeatedly although the cause needs a fix on their side.

The `startup_failure_reason` field on `SDKResultMessage`, typed `SDKStartupFailureReason` and available in Agent SDK v0.3.274 or later, says why Claude Code refused to start, so her app can offer the fix instead of a retry. Claude Code sets it on the `error_during_execution` result it writes before exiting on a known startup failure. That result carries zeroed totals, and its `errors` array holds the failure message.

```typescript
for await (const message of query({ prompt: "Hello" })) {
  if ("startup_failure_reason" in message) {
    console.log(message.startup_failure_reason, message.errors);
  }
}
```

To receive the result for every reason, she also sets `CLAUDE_CODE_STARTUP_FAILURE_RESULTS` to `1` in the `env` option.